**I allowed `www.example.com` for `web_fetch` in Managed Agents, yet `example.com` is refused. Aren't those the same site?**

Not for matching purposes. In Claude Managed Agents, an entry in `allowed_domains` or `blocked_domains` applies to the host you wrote plus everything beneath it. `www.` gets no special treatment; it is just another subdomain, so `www.example.com` does not include the parent `example.com`. Write the bare `example.com` and both hosts are covered.

Coverage only runs downward. Listing `example.com` takes in `docs.example.com`, whereas listing `docs.example.com` reaches neither its parent `example.com` nor a sibling like `api.example.com`. Letter case plays no part, because hostnames are compared case-insensitively. The rule is identical for `web_search` and `web_fetch` lists.